**Filling in a table of Claude Platform features with their HIPAA status and the endpoint each status covers. What goes in the row for adaptive thinking?**

Put "Eligible" in the status column and `/v1/messages` in the endpoint column. Adaptive thinking is the feature where Claude determines for each request whether to reason and how much, with no token budget set by you, and it is eligible for HIPAA readiness. The Messages API endpoint, `/v1/messages`, is the only endpoint named as applicable for this data-handling eligibility.

If your table has a zero data retention column as well, that entry differs slightly. Adaptive thinking is eligible there too, on the same endpoint, with the note that restrictions apply to Covered Models.